A freelance product designer is chasing software clients this month and wants her HubSpot leads judged against that target today, without committing to it for good.

She can state the target while the lead-triage skill is running. The skill, part of Anthropic's Small Business plugin, scores company fit against an ideal customer profile (ICP), meaning the industry and company size the owner wants. Its default ICP is any industry with 1–50 employees. The skill tells Claude that when the owner states an ICP at runtime, for example "focus on SaaS, 10–100 employees", Claude applies it in place of the default for that session only. The override does not carry into later sessions, so the designer would state it again the next time she wants the same focus.